An alerting rule at a manufacturing analytics company assumes that any new signing key means the old one is being retired, and that the new one will always be listed by the API ahead of use.

Neither assumption covers every case in the Access Transparency transparency log (beta, Claude Platform Compliance API). In a rotation, one key takes over from another. Anthropic can also add a key beside the current one. The `log_keys` array from `GET /v1/compliance/transparency_log/keys` lists such an added key after it starts signing checkpoints, the log's signed statements. Advance listing in `log_keys` applies to planned rotations.

The ML-DSA-65 key `acf4766b` is an example: it signs alongside the ECDSA key `1dff5fe4` from 2027-02-05, and `log_keys` lists it once it starts. The developer revises the rule and watches Anthropic's published key fingerprints, which announce planned new keys at least 30 days ahead.